The Authentication guide for Claude Platform compares four methods of authenticating to the Claude API: API keys, App Attest, Workload Identity Federation and CLI sign-in. CLI sign-in uses the `ant` command-line tool and is recommended for local development:

```bash
ant auth login
```

An API key is supplied through the `ANTHROPIC_API_KEY` environment variable, which the Anthropic SDKs and the `ant` CLI read automatically. Code that runs in CI, or on a server with an identity provider, uses Workload Identity Federation instead of CLI sign-in. App Attest is the remaining method in the comparison.